Two things never change in a furniture store's assembly helper: the tone instructions and the parts catalogue that follows them. Only the shopper's question differs. The developer wants Claude to reuse the unchanging opening and is unsure whether to mark the first piece, the last piece or the question.

Prompt caching in the Claude Messages API covers this case, and its marker is the `cache_control` field. The rule is to put it on the last block of the stable prefix, meaning the leading part of the prompt that stays the same from request to request. In this helper the prefix ends with the catalogue, so the catalogue block gets the marker. The shopper's question comes afterwards and varies, so it is outside the prefix.

```json
{
  "model": "claude-opus-5-6",
  "max_tokens": 16000,
  "system": [
    {"type": "text", "text": "<tone instructions...>"},
    {"type": "text", "text": "<parts catalogue...>", "cache_control": {"type": "ephemeral"}}
  ],
  "messages": [{"role": "user", "content": "Which screws hold the drawer rails?"}]
}
```